A value of `max_value` that is not all digits, is below 1 or is above 100 gets rejected in favor of the default 10, with a warning printed to stderr. Here `MAX` holds the `max_value` field read from a Claude Code plugin's settings frontmatter:

```bash
if ! [[ "$MAX" =~ ^[0-9]+$ ]] || [[ $MAX -lt 1 ]] || [[ $MAX -gt 100 ]]; then
  echo "⚠️  Invalid max_value in settings (must be 1-100)" >&2
  MAX=10  # Use default
fi
```

This check is how the plugin-settings skill, in the plugin-dev plugin of anthropics/claude-plugins-official, illustrates its advice to validate settings values.